A university library has switched catalog vendors, and the old lookup add-on must disappear from Claude in Slack. Last week's removal was undone overnight by an automated job.

Claude Tag Bundles give Claude tools in Slack, and the Claude Tag API (beta, Claude Enterprise organizations only) manages their plugins. The full procedure runs in this order:

1. Take the plugin out of any list the pipeline sends, so it isn't added back.
2. List the Bundles, read each one's plugins, and note which hold it.
3. Remove it from those Bundles by sending each full list without its ID.
4. Where the API refuses to change a Bundle, remove the plugin from it in claude.ai.
5. In claude.ai, clear attachments that step 2 can miss, including all of Slack, a Slack workspace, or a channel where an admin or member added it.

An already running session might still keep the plugin.